**The regional stage of ZDR setup on Amazon Bedrock: models and retention mode**

A company that offers zero data retention (ZDR) to its eligible end customers on Amazon Bedrock does some work per AWS account and some per region. Access to the program is requested a single time for each account, preferably with the AWS CLI when there are many accounts. Checking models and setting the retention mode is repeated in each AWS region in use, and only in accounts that have ZDR. Two ZDR accounts that each use three regions need two access requests and six regional passes.

The goal of a pass is retention mode `none`. Under it, Amazon Bedrock blocks any model that would store requests or responses, which is why the models are examined beforehand.

Two situations pause the work. If the account or project serves Claude Fable, the mode stays as it is, because `none` can block Claude Fable, and the company contacts its Anthropic account team. If the account or a project was set up for Enterprise Frontier Safeguards, the account team is asked before any mode change.

For every other model in use, the company sends the request titled "Check a model's effective mode and allowed modes" in AWS's data retention guide (https://docs.aws.amazon.com/bedrock/latest/userguide/data-retention.html). That request exists on the `bedrock-mantle` endpoint alone. When `allowed_modes` includes `none`, the account can use the model with ZDR. When it doesn't, the mode is left alone and the account team is contacted. A model that the request can't find might be offered only on `bedrock-runtime`, and it is tested after the mode is set.

Each endpoint has its own setting. On `bedrock-runtime`, these commands show the current mode, which is worth recording, and then change it:

```bash
aws bedrock get-account-data-retention --region us-east-1
aws bedrock put-account-data-retention --mode none --region us-east-1
```